**Finished, waiting on a tool, refused or out of room?**

When a long Claude turn stops offering a token to resume with, several different things may have happened. The answer may be complete, which a value such as `end_turn` signals. It may have stopped at `tool_use` or `refusal`, at `model_context_window_exceeded`, or at `max_tokens`, `server_timeout` or `pause_turn` with no token attached. Those six outcomes each have their own defined handling and shouldn't be treated as a normal ending. The field that separates the cases is `stop_reason`, which a client of Resumable Messages (Claude API, beta header `resumption-2026-10-08`) inspects on the last response.